An administrator wants Cowork sessions in a third-party (3P) Claude Desktop deployment to reach one internal service on port 8443, not every port on that server.

Claude Desktop v1.26832.0 (2026-08-06) added an optional `:port` suffix to `coworkEgressAllowedHosts` entries, which restricts an entry to the named port:

```
internal.corp.com:8443
*.corp.com:8443
```

At that release the suffix applied to the sandbox's web fetch, while shell egress waited on an updated virtual machine image. Later, v1.32352.0 (2026-08-17) extended it to shell commands and package installs in Cowork sessions, which until then could not reach a port-scoped host at all. In v1.26832.0 the Code tab treated a port-scoped entry as its bare host, on any port.

An entry without a port allows any port. An invalid entry is dropped by itself, with a warning in the logs.